**I've worked with securities-lending data for years. Does the ORTEX plugin just hand Claude raw figures, or is there guidance on interpreting them?**

There is guidance. The ORTEX plugin for Claude includes a skill named `ortex-short-analysis`, described as a methodology for reading short interest, short-squeeze risk, cost-to-borrow and securities-lending signals using ORTEX data. It is meant for use when, for example, a user asks how heavily a stock is shorted. The plugin's listing in the Claude marketplace also says that its bundled analyst skill "shows Claude how to read short-selling signals together."